An existing Claude API request may already rely on other platform features at the moment a developer decides that refusals should pass to another model. How those features behave once server-side fallback is added is documented on Claude Platform. The behavior is tied to the `fallbacks` request field, and the place to find it is the reference topic called Server-side fallback requests, which also holds the rules for that field.